Code should be self-documenting, and for that reason contributors to Anthropic's computer use quickstart are told to avoid inline comments. Related rules ask that each function stay focused on a single purpose, that names of variables and functions be clear and descriptive, that every Python function have type hints, and that Python code follow PEP 8 style. All of them belong to the Computer Use Demo's coding standards in `computer-use-demo/CONTRIBUTING.md` of `anthropics/claude-quickstarts`.